# How to trace the anthropic Python SDK with OpenTelemetry

The `anthropic` Python package can record a span (one timed step with a name, kind, status and attributes) for every request it sends to Claude. This tracing is in beta, so span names and attributes can change between versions.

**1. Install the OpenTelemetry SDK and an exporter.** The `anthropic` package depends only on `opentelemetry-api`, which records nothing by itself.

```
pip install -qU "anthropic>=1.14.0" opentelemetry-sdk opentelemetry-exporter-otlp-proto-http
```

**2. Build a tracer provider and register it globally.** A provider creates spans, processors receive them, and exporters deliver them.

```python
import os
import anthropic
from opentelemetry import trace
from opentelemetry.exporter.otlp.proto.http.trace_exporter import OTLPSpanExporter
from opentelemetry.sdk.resources import Resource
from opentelemetry.sdk.trace import TracerProvider
from opentelemetry.sdk.trace.export import BatchSpanProcessor, SimpleSpanProcessor
from opentelemetry.sdk.trace.export.in_memory_span_exporter import InMemorySpanExporter

provider = TracerProvider(resource=Resource.create({"service.name": "otel-cookbook"}))

memory_exporter = InMemorySpanExporter()
provider.add_span_processor(SimpleSpanProcessor(memory_exporter))
if os.environ.get("OTEL_EXPORTER_OTLP_ENDPOINT"):
    provider.add_span_processor(BatchSpanProcessor(OTLPSpanExporter()))

trace.set_tracer_provider(provider)
client = anthropic.Anthropic()
```

The client takes no tracing arguments because the SDK emits into the global provider. Call `trace.set_tracer_provider(provider)` before the first request you want traced.

**3. Choose the label.** Your backend uses `service.name` to label the spans from your process. Spans that the Claude API produces on Anthropic's side arrive under the label "claude-platform".

**4. Point the exporter at your backend.** `OTLPSpanExporter()` sends spans over OTLP (OpenTelemetry Protocol). It takes the address from `OTEL_EXPORTER_OTLP_ENDPOINT` and the headers from `OTEL_EXPORTER_OTLP_HEADERS`.

**5. Check locally.** After a request, `memory_exporter.get_finished_spans()` returns what was collected, and `memory_exporter.clear()` empties the buffer. Both processors share one provider, so the spans you inspect in memory also reach the backend when the endpoint variable is set.